A software company has an internal documentation server at `http://docs-mcp.example.corp:8080` and a separate search server. The developer isn't sure which address to hand over so employees can use them in claude.ai, or whether one entry covers both.

Behind a Claude Enterprise MCP tunnel, each MCP server needs its own custom connector, so two servers need two. A connector's URL joins three parts: the route name given to the server in the tunnel config, the tunnel domain shown on the tunnel's page, and the server's path. With the route `docs`, the domain `abc123.tunnel.anthropic.com` and the path `/mcp`, the result is:

```
https://docs.abc123.tunnel.anthropic.com/mcp
```

The search server's URL is built the same way from its own route name and path. If the company later deploys another install of the same tunnel, it skips every server that already has a connector.